Every change to a privacy policy goes through human review and approval when a team uses Anthropic's privacy-legal plugin to check for policy drift, the gap that opens when practice moves forward and the policy stays behind. What the tool supplies is draft wording for each gap plus flags on the decisions involved, and it stops short of editing the policy document. This limit is stated for the `policy-monitor` skill in the claude-for-legal repository, among the things that the skill does not do.